After installing the Zoom plugin from the anthropics/knowledge-work-plugins repository, a freelance developer notices that its Unity material is set up differently from slash workflows such as `/start`. She opens the file to see how it is meant to be reached.

The frontmatter, the block of settings at the top of the `zoom-video-sdk-unity` skill's `SKILL.md`, answers her question:

```yaml
user-invocable: false
triggers:
  - "video sdk unity"
  - "zoom unity sdk"
  - "unity custom video"
  - "unity video session"
  - "unity video wrapper"
```

The skill is marked `user-invocable: false`, and it lists five trigger phrases. Every one of them contains the word "unity", which matches the skill's subject: Zoom Video SDK wrapper integrations in Unity apps. A request from her about a "unity video session" uses one of the listed phrases exactly.